# Advice Column: "Is the Older Sonnet the Budget Choice?"

*"I'm starting a side project and assumed that Claude Sonnet 4.6, being a legacy model, would be the cheap option. Am I right?"*

It is the other way around. Claude Sonnet 4.6 charges $3 per million input tokens and $15 per million output tokens. Claude Sonnet 5.6 charges $2 and $10, a third less on each side, and it matches the older model's 1M-token context window and 128K max output.

The rest of the current lineup gives you a range. At the top is Claude Fable 5.2 at $8 / $40, followed by Claude Opus 5.6 at $4 / $20. The lowest entry price belongs to Claude Haiku 5.5, which starts from $0.10 / $0.50. All four current models have 1M context and 128K max output.

If you will reuse long prompts through prompt caching, look at cache reads too, because each model bills them as its own share of base input. Claude Sonnet 4.6 is among the models at 10%, which is $0.30 per million tokens. Claude Opus 5.6, Opus 5.5, Sonnet 5.6 and Sonnet 5.5 sit at 5%, so Sonnet 5.6 comes to $0.10. Claude Fable 5.2, Fable 5.1, Mythos 5.2 and Mythos 5.1 sit at 2.5%.

The two Sonnets also behave differently out of the box. Adaptive thinking, in which the model decides how much to think, is always on for Claude Sonnet 5.6, as it is for Fable 5.2 and Opus 5.6. Claude Sonnet 4.6 and Claude Haiku 5.5 are adaptive without being listed as always on. The effort parameter, which steers that thinking, defaults on the Claude API to `medium` for Sonnet 5.6 and `high` for Sonnet 4.6.